**We created the bucket ourselves, and it exists. Why does our test request still say `storage_bucket_required`?**

A bucket existing isn't enough. For Enterprise Frontier Safeguards (EFS, beta) on Claude Models on Google Cloud (Google managed), this error calls for two checks.

First, the bucket for the request's region must be active. After you save buckets with the data controls API, Anthropic checks each one, usually in about half an hour. In Python, signed in as an admin, retrieve the settings and look for the status `active`:

```python
project_number = "123456789012"

client = anthropic.Anthropic()

controls = client.beta.organization.providers.google.projects.data_controls.retrieve(
    project_number
)

print(controls)
```

Second, EFS must be turned on for the project that calls Claude. That means switching it on in the Verification Portal and having your Anthropic account team get Google to enroll it.